The sample prompt wrapped in `<avoid_excessive_markdown_and_bullet_points>` tags asks Claude to fold items into sentences rather than list them. Part of it reads:

```text
Instead of listing items with bullets or numbers, incorporate them naturally into
sentences. This guidance applies especially to technical writing.
```

Its stated goal is readable, flowing text that leads the reader through ideas without breaking information into isolated points. Depending on the model, a prompt this strict can remove structure that the content needs; Claude Fable 5.1 and Claude Sonnet 5.6 are two models where such rules may need removing.